At a real-estate listing site, one alert named "access denied" fires whenever the Claude API refuses a call for account reasons. Sometimes the fix belongs to the person who manages payments, and sometimes to the engineer who manages keys. The alert doesn't say which.

The Claude API separates these into two error types. `"billing_error"` is HTTP 402 and means a billing or payment problem. `"permission_error"` is HTTP 403 and means the action isn't allowed for this credential. Neither is retryable. In the Python SDK, the `.type` property on `APIStatusError`, the class for non-2xx responses, returns the type string, so the service can route each one:

```python
try:
    msg = client.messages.create(...)
except anthropic.APIStatusError as e:
    if e.type == "billing_error":        # 402
        ...  # alert whoever handles payments
    elif e.type == "permission_error":   # 403
        ...  # alert whoever handles credentials
```